Eight ad platforms can be run from Claude with a single marketplace plugin: ChatGPT Ads, Walmart Connect, Amazon Ads, Microsoft Advertising (Bing), LinkedIn Ads, TikTok Ads, Meta Ads, which covers Facebook and Instagram, and Google Ads. The link between Claude and these platforms is a hosted Model Context Protocol (MCP) server from Adspirer, and the plugin is called Adspirer Advertising Agent.